**Are Claude Code's marketplace allowlist and blocklist keyed by marketplace name, the way `extraKnownMarketplaces` is?**

No, they have a different shape. `extraKnownMarketplaces` is a map keyed by name, but `strictKnownMarketplaces` (the allowlist) and `blockedMarketplaces` (the blocklist) are arrays of source objects. This allowlist admits one GitHub owner and one internal host:

```json
{
  "strictKnownMarketplaces": [
    { "source": "github", "repo": "your-org/*" },
    { "source": "hostPattern", "hostPattern": "^git\\.example\\.com$" }
  ]
}
```

The first object matches every repository under the `your-org` owner and requires Claude Code v2.1.223 or later. The second is a regular expression tested against a source's host before any fetch. Because this list has no `{"source": "skills-dir"}` entry, skills-directory plugins stop loading under it.